**Citations on Microsoft Foundry**

Microsoft Foundry is one of the platforms where Claude's citations feature is available. With citations enabled on a document, Claude's response includes the exact passages that support its claims, so an application can verify answers and show users where they came from. On Foundry the feature is used through the Messages API, it works with all models, and its status is stable.